**Decision guide: full paths or MCP roots for a file-handling server?**

A Model Context Protocol (MCP) server whose tools work on local files needs some way for Claude to obtain file paths. There are two decisions to make.

**Decision 1: who supplies the path?**

*Users type full paths.* This gives the tool what it needs, but people must write out a complete path for every request, which is not user-friendly.

*The server uses roots.* Roots grant an MCP server access to chosen files and folders on the user's machine. They say what the server may access, and they give Claude context for finding files. A user can say "convert biking.mp4" and leave Claude to work out the full path automatically.

Choose roots when users should be able to name a file without its location. Roots also suit a machine with files spread across many directories: Claude's search is confined to the approved ones, so it finds files faster. A third reason is protection, since roots help keep sensitive files outside the approved areas from being accessed by accident. That benefit has a condition. The MCP SDK does not enforce roots automatically, so you must write the path checks into the server yourself.

**Decision 2: how does Claude learn the roots?**

Two methods are available:

- **Through tools.** Claude calls a tool such as `list_roots` to see which directories it can access.
- **Through the prompt.** The roots are injected directly into the prompt.

Either method informs Claude of the approved directories, while enforcing them remains the server's task.